`plugin_id` and `version` are the two path parameters of Download Plugin Version Archive, an endpoint in Anthropic's Plugins API for Claude Enterprise organizations. Both are strings and appear in `GET /v1/organizations/plugins/{plugin_id}/versions/{version}/content`. The first holds the ID of the Plugin, which starts with `plugin_`. The second holds the ID of the Plugin Version, which starts with `pluginver_`. This endpoint does not accept the word `latest` in place of a version ID.